The Claude API skill (claude-api) can handle several parts of a migration to Claude Opus 4.7, according to JetBrains. The company said the skill can update model references, move manual thinking settings to adaptive thinking, clean up outdated parameters and beta headers, and suggest the right effort level inline. JetBrains offered this as an example of a guided upgrade on JetBrains IDEs and Junie.